The `@ImageN` label is how a QuickDesign prompt points to an attached reference image: the first image submitted is `@Image1`, the second `@Image2`, and so on. The pre-generation checklist in the QuickDesign skill (anthropics/claude-plugins-community repository) has Claude confirm that every attached reference is named by its label somewhere in the prompt before generating. A prompt that uses three references explicitly, taken from the skill's guide, looks like this:

```
"@Image1 holds @Image2 / @Image3 in her right hand."
```